**Lecture notes: who controls the tool list in a preserved-thinking conversation?**

Preserved thinking lets a Claude model reuse its earlier `thinking` blocks, provided that the prefix check finds the preceding conversation unchanged. The tool list is part of what can change, and three parties can change it.

**1. The router.** Suppose an application gives each model its own `tools` array and its own `system` prompt, both constant. The conversation still sees them change whenever the route changes. If one model prefix-checks thinking blocks from the other, that difference is a break. The rule for such a pair of models is identical `system` and identical `tools`.

**2. An MCP server.** With the MCP connector, the tool list can differ from one request to the next, and the effect depends on the model. For Claude Fable 5.2 thinking blocks the change counts as an edit. For Claude Fable 5.1 and Claude Opus 5.5 blocks it does not. The advice is the same on every model with preserved thinking: test the integration, or pin the server's tool list where pinning is supported.

**3. The application, on purpose.** Two betas cover deliberate changes partway through a conversation, and their platform lists differ.

- `inline-tools-2026-09-15` defines a tool inside a message. It is documented for the Claude API, Claude Platform on AWS, Claude Models on Google Cloud (Anthropic managed) and Microsoft Foundry.
- `mid-conversation-tool-changes-2026-07-01` makes tool changes by reference. It is documented for the same four platforms and also for Google Cloud Vertex AI and Claude in Amazon Bedrock (`bedrock-mantle`).

*Discussion question.* An agent on Google Cloud Vertex AI wants to alter its tools mid-session. Of the two betas, only the by-reference one is documented for that platform.